The controller of a retail group with several subsidiaries wants evidence that the books were shut properly at year end: accounts reconciled, entries approved, statements reviewed. She needs a test plan that a junior colleague can follow.

For period-end close and reporting controls, the `sox-testing` skill in the finance plugin of Anthropic's knowledge-work-plugins repository tells Claude to provide its Financial Close template. It has five steps:

1. Verify account reconciliation completeness and timeliness.
2. Test journal entry approval and segregation of duties.
3. Verify management review of financial statements.
4. Test consolidation and elimination entries.
5. Verify disclosure checklist completion.

The skill's usage line takes the control area followed by the testing period:

```
/sox financial-close 2024
```

The skill supports SOX 404 control testing without giving audit or legal advice. Its workpapers should be reviewed by qualified financial professionals before use in audit documentation.